**Provider credential (Claude Code LLM gateway)**

The provider credential is what an LLM gateway for Claude Code uses to forward requests to the upstream model provider. Its form depends on the upstream. For the Anthropic API, it is an API key from the Claude Console. For a cloud provider, meaning Amazon Bedrock, Google Cloud's Agent Platform or Microsoft Foundry, it is a set of cloud credentials with model access. Having this credential is a prerequisite for rolling the gateway out to an organization.